**`default` as the workspace in a session link**

`default` in `https://platform.claude.com/workspaces/default/agents/sessions/{session_id}` refers only to the organization's Default workspace. It does not act as a wildcard. The Anthropic Console offers no workspace-agnostic route to a Claude Managed Agents session, so when the session lives in a different workspace this link lands on a "Session not found" page. No automatic redirect takes place. The page includes a **Search workspaces** button that will locate the session, and substituting the real workspace ID into the link avoids the error page.